Blank labels in an internal role picker can follow an Anthropic SDK upgrade. If the picker lists or retrieves a Claude Enterprise organization's RBAC (role-based access control) roles and shows each role's `name`, it loses its text once requests go out on API version `2026-10-21`, the default in newer SDK and `ant` CLI releases. That version leaves `name` out and reports no error. Pointing the code at `display_name` restores the labels.